An agent dashboard at an eyewear retailer has two fields per ticket, a short description and a category. The developer's current prompt never says what a response should look like, so the code has no fixed place to find either value.

Anthropic's example ticket routing prompt for the Claude API spells out the format. Claude is told to write a one-sentence summary of the request inside `<summary>` tags first, then the classification label, called the intent, inside `<intent>` tags. The prompt ends with a reminder:

```
Remember to always include your one-sentence summary before your intent output. The summary should be enclosed in <summary> tags and the intent in <intent> tags. Return only the summary and the intent.
```

The last sentence asks Claude to leave everything else out. Each tagged part can then fill one dashboard field.